**Q: I'm new to Claude Managed Agents. When the launch-your-agent skill asks what my agent needs to read, what does it do with my answer?**

That question is Q3, "Inputs", in the skill's founder interview (`references/interview.md` in the GitHub repository anthropics/launch-your-agent): "What does it need to read or know to do this well?" Claude sorts each input you name into a Claude Managed Agents primitive, meaning a configurable building block, and the guide calls this step the heart of the config. Content you already have, such as docs, samples or exports, becomes Files attached to the session or deployment, or gets pasted into the kickoff. Live public information is covered by `web_search` and `web_fetch`, which are already in the toolset. Your code becomes a GitHub resource on the session or deployment.